**`claude auth logout` after an organization is removed from managed settings**

`claude auth logout` is the command that developers run in their terminal as the final step when an admin removes the organization from Claude Code's managed settings, undoing the setup that kept those settings beside the Enterprise Admin Console.

```
claude auth logout
```

The command removes the leftover sign-in to the organization. Its reach is wider than that one sign-in, because it also removes the developer's other Claude Code logins.